To tell the Claude API which organization key to switch off, a caller puts that key's ID into the URL path, between `api_keys/` and `/disable`. For a key whose ID is `apikey_01BcDeFgHjKmNpQrStUvWxYz`, the request line is:

```
POST /v1/organizations/api_keys/apikey_01BcDeFgHjKmNpQrStUvWxYz/disable
```

The string in that position is the path parameter `api_key_id`, and the route belongs to Disable API Key, one of the beta organization endpoints.